After moving from `web_search_20250305` to `web_search_20260209` or a newer version, response-handling code for the Claude API should be ready for output from code execution. The newer web search versions list code execution in `allowed_callers` by default, and any tool that lists it there makes this output possible. It arrives in a `code_execution_tool_result` block.

```json
{
  "tools": [
    { "type": "web_search_20260318", "name": "web_search" }
  ]
}
```